# How to add a feature-flag tool to Sentry autofix

The Sentry autofix quickstart for Claude Managed Agents ends each fix with a pull request that waits for review. Its CLAUDE.md suggests an extension for that wait: a second custom tool with which the agent asks to turn off a LaunchDarkly flag for the broken code path. These steps follow its rules.

1. **Keep the tool on the host.** Build it like `open_pull_request`, the existing custom tool that the agent calls and the host server answers.
2. **Fix the flag key in config.**
3. **Wait for a person.** The host calls LaunchDarkly only after someone approves, for example through a Slack button or a CLI prompt. Anyone able to trigger an error can start a session, so an unapproved flip would let an outsider disable a feature with bad requests. Pull requests come with a reviewer, while flag changes have one only if you put one there.
4. **Make the handling safe to replay.** The host's `drive()` function uses a single path for first connects, reconnects and restarts: it opens the stream, replays `events.list`, and tails. New handling must be idempotent against that replay. Follow the `answered` set, which stops a tool call from receiving two answers.

A companion extension tells the team about the pull request. Post its URL to Slack from the `pr_opened` branch in `handleCustomTool`. The host does the posting with text that the host writes, and the session itself is not given a Slack tool.